# Four Misconceptions About Claude's Files API, Corrected

**"It works like a network drive: whatever goes in can be fetched back."** The Files API covers four kinds of operations. You upload a file to Anthropic's secure storage and get a unique `file_id`, you reference that ID in Messages requests, you manage files with list, retrieve and delete, and you download. Download is the narrow one: it applies only to files that skills or the code execution tool created.

**"A file vanishes when the request finishes."** Storage outlasts the request. A file stays until someone explicitly deletes it or it reaches its configured expiration, and for that reason the feature is not eligible for zero data retention (ZDR). This is a property of the design rather than a sign of beta status: the Files API is stable on the Claude API, Claude Platform on AWS, Claude Models on Google Cloud (Anthropic managed) and Microsoft Foundry (hosted on Anthropic).

**"Anthropic tracks which of my users owns each file."** No file is tied to an end user, a conversation or a session. Every API key that can reach the workspace can reach every file in it. Ownership records belong in your application, and file IDs should stay on the server.

**"One workspace can hold every customer as long as the IDs are distinct."** The workspace is the isolation boundary for files, so a multitenant application should create one workspace for each tenant to get hard isolation. An organization can have up to 1,000 workspaces by default, and the account team handles requests beyond that. On Claude Platform on AWS and Claude Models on Google Cloud (Anthropic managed), the cloud provider's IAM decides who reaches a workspace, so review those rules before depending on this layout.